**"Automatic context compaction": the baseline run**

The Claude Cookbook tutorial "Automatic context compaction", published November 24, 2025, opens with a baseline experiment before it enables any compression. An AI customer service agent on `claude-sonnet-4-6` works through a queue of 5 support tickets, driven by the beta tool runner of the Anthropic Python SDK (`client.beta.messages.tool_runner`, which runs the tool-calling loop). The `compaction_control` parameter, which replaces the conversation history with a summary once token usage passes a threshold, is left unset. The run therefore shows how context grows when the whole history is kept. The tutorial requires Python 3.11 or higher and Anthropic SDK 0.74.1 or later.